`/corporate-legal:cold-start-interview` runs the house cold-start for the corporate-legal plugin in Anthropic's Claude for Legal. A cold-start interview asks how the practice works, reads seed documents and writes the practice profile that the other skills read from. In this plugin the command accepts an optional flag, `--new-deal`, for a deal kickoff:

```
/corporate-legal:cold-start-interview --new-deal
```